**Q: What could make `updateMeetingSetting` crash on Android in Zoom's React Native Meeting SDK?**

A missing or invalid language value is one documented cause. The Zoom plugin for Claude, in anthropics/knowledge-work-plugins, describes the wrapper's Android bridge (the wrapper's Android-side code behind its React Native API) as fragile. According to the plugin's notes, `updateMeetingSetting` reads the language with this call:

```
config.getString("language")
```

It then splits the value without robust null checks beforehand. The notes warn that passing a missing or invalid language can crash or throw. If your settings update fails on Android, check that the configuration you pass to `updateMeetingSetting` includes a valid `language` value.